Beta status, a per-request opt-in and eligibility for zero data retention (ZDR) all describe the Claude Platform feature that displays an agent's notes between tool calls. The opt-in is the `thinking-display-updates-2026-08-18` beta, which has to accompany every Messages API request rather than only the first. The ZDR eligibility carries a condition: Covered Models are subject to restrictions. The feature in question is progress updates, available on select models such as `claude-opus-5-5`.